**Q: I disabled a community skill with legal-builder-hub last month. What's the command to turn it back on?**

Use the same command that turned it off. In the legal-builder-hub plugin of Anthropic's claude-for-legal repository, you re-enable a skill by running `/disable` again with the same skill name:

```
/disable [skill name]
```

Disabling works by renaming, for example changing the skill's `SKILL.md` to `SKILL.md.disabled` so that Claude stops discovering it as active. The workflow behind the command comes from the plugin's `skill-manager` reference skill. It recognizes that the named skill is already disabled and flips the rename back.